**I wrote `mcp__github(repo:x)` in my Claude Code deny list to cover every tool on my GitHub server, and it does nothing. Why?**

Claude Code skipped it. An MCP parameter rule must name exactly one tool and a parameter, as in `mcp__github__create_pull_request(repo:x)`. While loading a settings file, Claude Code drops three kinds of rule: whole-server rules like your `mcp__github(repo:x)`, tool-pattern rules like `mcp__github__*(repo:x)`, and any MCP allow rule that has parentheses.

You can confirm this in two places. The skipped rule is listed in the invalid-settings dialog when an interactive session starts, and it also appears in the output of `claude doctor`. To cover several tools, write one deny rule for each. Settings-file parameter rules for MCP tools also require Claude Code v2.1.352 or later.